**Tutorial: narrowing a usage spike from a month to a minute**

Suppose that usage jumped sometime this month. The Usage and Cost Analytics API can locate it in three requests to the usage endpoint, and the cost endpoint takes the same project parameters. Both need the beta header `analytics-usage-cost-2026-08-24`. The snippets show the relevant query parameters only.

**Step 1: find the project and the day.** Ask for one row for each project in daily buckets, over as many as 31 days.

```
group_by[]=claude_project_id&time_bucket_width=1d&ending_at=...
```

Copy the `claude_project_id` from the row that stands out.

**Step 2: find the hour.** Keep only that project, and split it by one project tag, here `service`.

```
claude_project_ids[]=claude_proj_...&group_by[]=tags.claude_project[service]&time_bucket_width=1h&ending_at=...
```

If the project is an upgraded project, repeat `claude_project_ids[]` once for each of its IDs. Hourly buckets with project or tag grouping cover at most 3 days and permit 1 project tag.

**Step 3: find the minute.** Change the width to `1m` and shrink the range to 6 hours or less. The limit of 1 project tag still holds. You can add `token_type` at `1h` or `1m`, since it and `cost_type` don't count as another dimension. You can't add `model`, because those widths aren't supported with another dimension, and the API returns a `400` error.

**The same parameters outside a raw URL.** In the `ant` CLI, `--group-by` takes whatever follows `group_by[]=`, such as `tags.claude_project[service]`, and `--claude-project-id` takes project IDs. The SDK names are `group_by` and `claude_project_ids`, with these variants: `groupBy` and `claudeProjectIds` in Java, `groupBy` and `claudeProjectIDs` in PHP, `GroupBy` and `ClaudeProjectIds` in C#, and `GroupBy` and `ClaudeProjectIDs` in Go.